Messages that have gone missing from a resumed Claude Code session can result from having had that session open in two places simultaneously, either two terminals or two `claude -p` runs. Both writers share one transcript file, and a later resume may lack what one of them added. Giving every run its own copy of the conversation avoids this, so put `--fork-session` on each of the `claude` commands, not just one:

```bash
claude --continue --fork-session
```